**Notebook 3: Custom Skills Development**

"Custom Skills Development" is Notebook 3 in the Claude Cookbook's Skills notebook series (October 2025). It covers three topics: building your own specialized financial skills, creating company-specific templates, and implementing advanced automation. It is the recommended next step after "Claude Skills for financial applications", the notebook that works with Claude's Excel, PowerPoint and PDF Skills and that itself assumes Notebook 1, "Introduction to Skills".